A revenue operations manager is evaluating the Common Room plugin from Anthropic's knowledge-work-plugins repository. He wants to know where Claude learns about his team's employer and how soon reps will be asked to type it in themselves.

The plugin's my-company-context.md reference lists five ways to gather that information, in this order:

1. Fetch the `Me` object.
2. Look up the user's company in Common Room.
3. Search the web.
4. Check the session context, meaning the current conversation.
5. Ask the user once.

Asking comes last and applies only if the earlier four have not supplied the context. The web search is conditional too, used when Common Room's data is sparse or looks stale. What is gathered lets skills tailor account research, call prep and outreach to the user's product.